`ccr_agent_deleted` is the activity type that records the deletion of a Claude Code agent in the Claude API's compliance feed (GET `/v1/compliance/activities`). `agent_id` identifies the deleted agent. `cascaded_agent_ids` lists agents assigned to individual Slack channels that the same request also deleted because the agent in `agent_id` was assigned to their entire Slack workspace, and it is empty when there were none. The list is capped at 100 entries, and `cascaded_agent_ids_truncated` is true when the request deleted more agents than the list shows.